A finance controller at an architecture practice would like recurring payroll steps to need less manual work, and she wants a way to see where payments stand. She asks a colleague whether an AI assistant could take on either job. The Zoho Payroll MCP connector, which is listed on Claude's marketplace and lets AI assistants manage payroll using natural language, is described as covering both. According to its listing, the connector can automate payroll workflows, and it can monitor payment status and compliance status. The listing attaches a condition to these abilities: they apply "with the required permissions." For the controller, this means that the automation and the monitoring depend on the connector having those permissions, so she needs them in place before relying on either one.